IT and Security teams need infrastructure and controls to support AI applications, agents and workflows at scale. On one enterprise AI platform in the Claude Marketplace, Tines supplies that layer, while the applications, agents and workflows themselves are powered by Claude. The platform with this split of roles is Tines 3B.